**Claude Desktop still talks to Salesforce fine through our `headless-360` URL, so I assume we can leave it alone indefinitely. Right?**

No, there is a deadline. A managed MCP server URL ending in `headless-360` points to Salesforce's beta hosted MCP server, and Salesforce retires that server on March 8, 2027. Plan to move Claude Desktop to the current server before that date.

Allow time for several people to act. A Salesforce admin has to redo the org preparation, which yields a new Consumer Key. Whoever manages Claude Desktop then updates the plugin marketplace entry and the MCP server entry. Finally, every user installs and connects the new Salesforce plugin, because the beta's plugin stops working as soon as those entries change.